Claude Desktop on 3P discards a Bedrock base URL returned by a bootstrap server if its origin differs from the origin of `bootstrapUrl`, the rule known as origin pinning. Two situations avoid it: `bootstrapOidc` is set, or the URL was set through an MDM (device management) profile, the local configuration file or the Enterprise Admin Console instead of being delivered by the server. The key that holds this URL, used for VPC endpoints or gateway proxies, is `inferenceBedrockBaseUrl`.